**One thread in my multiagent Claude Managed Agents session hit the budget, yet the session reports `requires_action`. Shouldn't it say `budget_reached`? And am I even allowed to respond?**

The report is correct, because a pending tool ask outranks the spend cap. When one thread is at `requires_action` and another is at `budget_reached`, the session level shows `requires_action`. Answer the ask the way you normally would. Events such as `user.tool_confirmation` and `user.custom_tool_result` are settle events, which resolve work already in progress, and the cap does not block them. Your answer settles the ask only: work paused at the cap resumes when you change or remove the budget.